**Q: Our pricing logic lives behind an internal HTTP service. Do I have to upload it to Anthropic or rewrite it so Claude can run it as a tool?**

No, it stays where it is. With client-side tool use on the Claude API, the tool definition you pass to Claude performs no calculation. It only signals to your application that a tool should be used, with whatever arguments Claude specifies. Your application then runs its own implementation, which can call an HTTP endpoint or a database.

The Python insurance chatbot in Anthropic's customer support agent guide pairs its `get_quote` definition with an ordinary local function:

```python
import time

def get_quote(make, model, year, mileage, driver_age):
    """Returns the premium per month in USD"""
    time.sleep(1)
    return 100
```

That body is a stub. Replace it with the request to your pricing service.